**Choosing a tool in Meridian Connector for QuickBooks: a decision guide**

Meridian Connector for QuickBooks, a plugin on the Claude marketplace, lets users change QuickBooks Online without leaving Claude. According to its listing, Claude can use it to read from and write to QuickBooks Online securely. A useful first question for any request is therefore whether the task is to look something up or to change something.

**If the task is to see a report,** start with the reporting tools. For amounts owed to vendors, sorted by how long they have been outstanding, the matching name is `get_aged_payables`. For amounts that customers owe, sorted the same way, it is `get_aged_receivables`. A balance sheet corresponds to `get_balance_sheet`. The connector also has `fetch_quickbooks_report`, whose name is not tied to one particular report.

**If the task concerns a customer,** two tools are named for it: `create_customer` and `deactivate_customer`.

**If the task is setting up tax,** the connector offers `create_tax_code_with_rates`.

**If no specifically named tool fits,** look at the generic entity tools, whose names refer to an entity and not to one record type. They are `create_entity`, `describe_entity`, `delete_entity` and `batch_entity_operations`.

**If several companies are connected,** check the access level of the one involved. The connector lets the user choose read-only or read-write access separately for each QuickBooks Online company, so a task that changes the books belongs with a company that was given read-write access.